Tidying a crowded Slack channel list with Claude's help starts with you supplying the list, either pasted as text or as a screenshot. Claude suggests an organizing scheme, and applying it is your job. The reason is a Slack rule: apps get no access to a user's sidebar, notification preferences, channel membership, or DMs with other people. Claude Tag, which runs Claude as an app in a Slack workspace, falls under that rule.